# Choosing How Events Enter an MCP Events Server

A server that implements the MCP Events Extension (SEP-3415, created 2026-10-05) has to move upstream happenings to subscribers. The SEP's non-normative SDK guidance offers several patterns, and the shape of the upstream decides among them. The snippets are Python.

**Is the upstream a poll-only API?** Write a check function, which returns changes since a cursor. For push subscribers, the default poll-driven pattern has the SDK loop over that function for each subscription and write results to the stream. Gmail's history endpoint is the typical case.

**Does the upstream push to you?** Webhooks, WebSocket listeners and change streams call for direct emit. Calling `server.emit()` for an event type enables real-time push and webhook delivery with no internal polling loop. Two forms exist.

*Broadcast emit* fits an upstream that sends everything regardless of subscription arguments, such as a PagerDuty webhook that fires for every incident. No subscription is named. The SDK fans the event out to each active subscription for that event name, calling the author's `match` hook and then the `transform` hook. For incidents, `match` can filter by `severity` and `transform` can redact fields per subscriber.

```python
server.emit(Event(name="incident.created", data={...}))
```

*Targeted emit* fits a server that set up one upstream listener per subscription and already knows where an event belongs.

```python
server.emit(Event(name="slack.message", data={...}),
            subscription_id=subscription_id)
```

**Is the upstream push-only, with no cursor-addressable change feed?** Then no useful check function exists. Declare the event with `emit_only=True` and omit the function. Poll requests for that event type are answered from the SDK's emit-fed ring buffer.

| Upstream | Pattern |
| - | - |
| Poll-only API | Check function, poll-driven push |
| One feed for all subscribers | Broadcast emit |
| One listener per subscription | Targeted emit |
| Push-only, no cursor | `emit_only=True` |